**I've worked in-house for years, and my impression is that most CLOs were already using generative AI back in 2023. Does the survey data bear that out?**

No. Anthropic's guide "Claude for the legal industry", citing the 2026 FTI Consulting / Relativity General Counsel Report, puts CLO generative AI use at only 20% in 2023, or one in five. By the 2026 report the figure had climbed to 87%. The guide calls this longer-term trajectory "even sharper" than the one-year change in the same research, in which the share of general counsel reporting generative AI use within their teams rose to 87% from 44% the prior year.